**Typed exception classes in the Claude API SDKs**

A typed exception class is an error class that a Claude API SDK raises for one kind of failure, such as `RateLimitError` for HTTP 429 in the Python SDK. Each HTTP status code maps to a specific class per SDK, so the class itself tells the program what went wrong. Error handlers should always catch these classes instead of comparing the wording of error messages.

```python
try:
    msg = client.messages.create(...)
except anthropic.RateLimitError as e:   # 429
    ...
```